**Feature clients and host-only actions in the Zoom Video SDK for Web**

In the Zoom Video SDK for Web, the VideoClient (`client`) hands out specialized feature clients, each covering one area. The video-sdk/web skill of the partner-built Zoom plugin, in Anthropic's knowledge-work-plugins repository, lists eight.

| Access method | Purpose |
|---|---|
| `client.getMediaStream()` | Video, audio, screen share, devices |
| `client.getChatClient()` | Sending and receiving messages |
| `client.getCommandClient()` | Custom commands such as reactions |
| `client.getRecordingClient()` | Cloud recording control |
| `client.getLiveTranscriptionClient()` | Live captions |
| `client.getLiveStreamClient()` | RTMP streaming |
| `client.getSubsessionClient()` | Breakout rooms |
| `client.getWhiteboardClient()` | Collaborative whiteboard |

Chat and recording show how the skill's examples differ on permissions. The chat client offers `chatClient.send(text)` for a message to everyone and `chatClient.sendToUser(userId, text)` for a private one, and the skill attaches no host-only label to either. Incoming messages arrive through the `chat-on-message` event, whose payload carries `sender.name` and `message`.

Cloud recording is labeled host only. The host gets the recording client and calls `startCloudRecording()` or `stopCloudRecording()` on it. The `recording-change` event reports the status in `payload.state`.

A second host-only action sits on the VideoClient itself. The call `await client.leave()` takes the user out while everyone else stays. The call `await client.leave(true)` ends the session for all participants and is reserved for the host.